**Sending a version value when retrieving an RBAC Group**

The string `2026-10-21` appears in the sample request that fetches an RBAC Group from the Claude API, a call reserved for Claude Enterprise organizations:

```bash
curl https://api.anthropic.com/v1/organizations/rbac_groups/$RBAC_GROUP_ID \
    -H 'anthropic-version: 2026-10-21' \
    -H "Authorization: Bearer $ANTHROPIC_API_KEY"
```

It is the value of the `anthropic-version` header. Although the sample sends that header, Get RBAC Group marks it as an optional string, so it is accepted on the request without being listed as required.